In early April 2026, the developer of a cricket-statistics app shelved a plan to call Claude through Amazon Bedrock's new Messages API endpoint. The April 7 research preview was available in `us-east-1`, and access went through an Anthropic account executive. The app serves fans on several continents.

The picture changed on April 16, 2026, when Claude in Amazon Bedrock opened to all Amazon Bedrock customers. Claude Opus 4.7 and Claude Haiku 4.5 became available self-serve from the Bedrock console, in 27 AWS regions, with both global and regional endpoints.

The developer can revive the plan by starting in the Bedrock console, picking Claude Opus 4.7 or Claude Haiku 4.5, choosing a global or a regional endpoint, and sending requests to the Messages API path:

```
/anthropic/v1/messages
```